**No new thinking in a continued answer**

A math homework helper calls claude-opus-5-6 with `thinking` enabled. When a response is refused partway, it has another model carry on from the partial text. The developer notices that these continuations contain no new thinking and suspects a bug.

The behavior comes from fallback credit, the Claude API beta (`fallback-credit-2026-07-01`) in which a refusal's token lets a retry on a fallback model continue the response. For a continued response, thinking stays on only when the partial output ended with a server or MCP tool result. In every other case the fallback model resumes the text directly.

The helper's partial answers end in ordinary prose, so its parser should expect text straight away. The developer should keep sending the same `thinking` value on the retry, since `thinking` is among the fields that must match the refused request.